Speed and low cost are the two traits that point to a single model on the Claude API. Picture a developer building a ticket router who says, "I need something fast," while a colleague asks for "the cheap one" and a third person writes "use the latest haiku." None of them needs a different model. The words "fast" and "cheap", the name "haiku" with or without "5.5", and attribute wording like "newest haiku" all mean Claude Haiku 5.5, whose exact model ID is `claude-haiku-5-5`.